**My app has an "edit an earlier message" button. With Claude message threads, can I just set `previous_message_id` to an older response and go on from there?**

That doesn't work. A message thread on the Messages API (beta, header `message-threads-2026-08-12`) is append-only: each response `id` can be continued once, and you always continue from the latest one. An older response in the thread has already been continued by the turn that followed it.

After every response, overwrite your stored `id` with the new one and use it as the next `previous_message_id`. For the edit button, take your own copy of the conversation, apply the edit, and send it in full in a new request with `"thread": {"type": "create"}`, along with `system` and `tools`. Continue from that response's `id`.